Customers of a knitting-pattern assistant keep writing in to ask why it follows requests like "resize this for a toddler" and converses naturally. The developer, who built it on Claude, wants a short help-page answer with something citable behind it.

Part of the answer is reinforcement learning from human feedback (RLHF). Claude has been trained using RLHF to be a more helpful assistant. The technique trains a pretrained language model to act in ways consistent with human preferences, which can include following instructions more effectively or behaving more like a chatbot. In the process, humans rank two or more example texts, and the model is encouraged to prefer outputs resembling the higher-ranked ones. Pretrained models alone are not inherently good at answering questions or following instructions; fine-tuning and RLHF refine them. For a citation, the help page can link to Anthropic's paper on RLHF at https://arxiv.org/abs/2204.05862.